An AI agent calls tools, retrieves context and works through several steps before any output reaches a customer, "with a different way to fail at each step." Anthropic names this as the hard part of evaluation: what people ship now is an agent of that kind, not a single prompt. The explanation comes from Anthropic's description of its webinar "Evals for AI Agents: How Product Builders Get the Most Out of Every New Model".